**Team conventions for Claude Fable 5.2 requests in our Java services**

These rules apply to Claude Java SDK code that calls `claude-fable-5-2` with refusal fallbacks, the mechanism that hands a refused request to other models.

**Rule 1: the parameter and its beta header go together.** The server-side `fallbacks` parameter is sent on the beta messages call with the header `server-side-fallback-2026-07-01`. In Java, add `.addBeta(AnthropicBeta.SERVER_SIDE_FALLBACK_2026_07_01)` to the beta `MessageCreateParams.builder()`, alongside `.fallbacksDefault()`.

**Rule 2: name models only through `BetaFallbackParam`.** A service that chooses its own fallback models calls `.fallbacksOfFallbackParams(...)` in place of `.fallbacksDefault()`, with one list entry per model.

```java
import com.anthropic.models.beta.messages.MessageCreateParams;

MessageCreateParams params = MessageCreateParams.builder()
    .model("claude-fable-5-2")
    .maxTokens(16000L)
    .addBeta(AnthropicBeta.SERVER_SIDE_FALLBACK_2026_07_01)
    .fallbacksOfFallbackParams(List.of(
        BetaFallbackParam.builder().model(Model.CLAUDE_OPUS_4_8).build()))
    .addUserMessage("Draft a product description.")
    .build();
```

**Rule 3: change the block types, keep the method name.** To attach an image or other content block on the beta builder, call `.addUserMessageOfContentBlockParams(...)`, which is spelled exactly as on the non-beta builder. Reviewers should reject `addUserMessageOfBetaContentBlockParams`, because it is the wrong name. The word "Beta" appears in the element type: the beta builder wants `BetaContentBlockParam` items such as `BetaContentBlockParam.ofImage(BetaImageBlockParam.builder()...build())`, where the non-beta builder wants `ContentBlockParam`.

**Rule 4: match the mechanism to the provider.** Rules 1 and 2 describe the server-side form. A service running against a provider without server-side support uses the client-side `BetaRefusalFallbackInterceptor`. Start from the sample at `anthropic-java-example/src/main/java/com/anthropic/example/FallbacksExample.java` in the Java SDK repo.